A warehouse-slotting planner lets operators pick among four Claude models. Its run log has a column for how hard the model was asked to think, and because the code never sets anything, the developer hard-coded `medium` in every row.

That column corresponds to the effort parameter, which steers adaptive thinking, and its default on the Claude API depends on the model:

| Model | Default effort |
| :-- | :-- |
| Claude Fable 5.2 | `high` |
| Claude Opus 5.6 | `medium` |
| Claude Sonnet 5.6 | `medium` |
| Claude Haiku 5.5 | `medium` |

The log is therefore wrong for every Claude Fable 5.2 run, the only one of the four that defaults to `high`. The fix is to record the default per model or to set effort explicitly. If the planner adds a model that has no default effort value listed, that model doesn't support the parameter.